Whether one session can run with no tools at all depends partly on its skills in Claude Managed Agents (beta). A session that ends up with an empty skill list can have its tools cleared, with `null` or an empty array. A session that still has skills, including ones inherited from the agent version, cannot: those skills need the `read` tool, and the create request gets a 400 error. The check compares the `tools` value in `agent_with_overrides` against the session's effective `skills`.